**Q: I run a criminal defense clinic, and a colleague down the hall runs family law. I assumed the legal-clinic plugin has ready-made intake defaults for both of us. Is that right?**

Only for your colleague. The legal-clinic plugin in anthropics/claude-for-legal has generic intake defaults for four practice areas: Immigration, Housing, Family and Consumer. The Family defaults cover relationship, issue, children, safety, orders and hearings. The Consumer defaults cover debt type, contacts, documentation, filings and deadlines.

Criminal defense is an option when `/legal-clinic:build-guide` asks which clinic the guide is for, but it falls outside those four areas. For any such practice area, the skill tells Claude to ask you, the supervising attorney, to describe the intake from scratch.